During an outage, a hotel concierge bot dropped from Claude Fable 5.1 to an older model and added a "running in fallback mode" banner to its system prompt. The banner stayed. The fallback turn reported only a model drop, but trouble appeared once the chat was back on Claude Fable 5.1.

This is a failure of the Claude API's prefix check, which requires the conversation before a `thinking` block to be unchanged. A re-rendered system prompt or tool list that persists past the switch reaches Claude Fable 5.1 alongside blocks minted under the old text. A prompt that depends on which model answered last has the same effect. The first Claude Fable 5.1 turn afterwards shows `system_rerendered`, `tool_set_changed` or `tool_schema_changed`.

On a downgrade, the older model's turn in between shows just the model drop, so inspect the return turn. Deliver such notices as an appended `role: "system"` message.